**Keeping the egress allowlist flowing to Claude Desktop's embedded sessions**

Claude Desktop runs embedded Claude Code sessions and delivers the egress allowlist to them. An administrator who deploys `managed-settings.json` to point machines at a Claude apps gateway should preserve that delivery. Doing so takes one more entry next to the login keys `forceLoginMethod` and `forceLoginGatewayUrl`: the `parentSettingsBehavior` key, with the value `"merge"`.

```json
"parentSettingsBehavior": "merge"
```